**Describing the input a client tool expects**

Suppose your code runs a stock lookup that needs a ticker string, and you want the model's `tool_use` blocks to supply input in that shape. In the Claude API you state the shape as a JSON schema in the tool's `input_schema` field. The same entry in the `tools` array identifies the tool through `name`. A `description` can be omitted, although including one is strongly recommended.

```json
[
  {
    "name": "get_stock_price",
    "description": "Get the current stock price for a given ticker symbol.",
    "input_schema": {
      "type": "object",
      "properties": {"ticker": {"type": "string"}},
      "required": ["ticker"]
    }
  }
]
```